**Our threads tend to end with everyone agreeing and nothing happening. When I have Claude Cowork write the decision log entry, how can I make it something I can chase people on?**

Require a name and a date for every action. Include the wording "who owns each next step with the date they committed to" in your decision-log prompt to Claude. That requirement converts vague agreement into accountable line items, each with an owner and the date that person committed to, so you have something specific to follow up on. An entry saying the team agreed to contact the vendor gives you little to act on, whereas one listing who said they would do it, and by when, tells you whom to ask.